Following a setup guide, a developer at a wind farm operator searches **Organization settings** in claude.ai for the place to connect a turbine inspection server. The entry the guide describes isn't there.

That entry is the **Tunnels** page, where MCP tunnels are managed. When it's missing, or when its link opens a different settings page, check two things:

1. You are an Owner (Owner or Primary Owner) in an organization on the Enterprise plan.
2. No compliance configuration in the organization rules out tunnels.

A developer without the Owner role needs an Owner to open the page at `https://claude.ai/admin-settings/tunnels`. If both conditions hold and the page still doesn't appear, ask the Anthropic account team for access to MCP tunnels.